The accessibility-review skill, included in the Design plugin in Anthropic's knowledge-work-plugins repository, lists three criteria under Understandable in its WCAG 2.1 AA quick reference. These are 3.2.1 (predictable on focus, with no unexpected changes), 3.3.1 (error identification that describes the error) and 3.3.2 (labels or instructions for inputs). Under Robust it lists a single criterion, 4.1.2, which asks for a name, role and value for all UI components.